The `inference_geo` setting pins the geography that serves a Managed Agents (beta) agent's model requests. Its allowed values are `"us"` and `"global"`. It is written in the `model` config object on agent create, beside the model's `id`, so a bare model string cannot express it. A value placed in a per-session `model` override, passed through `agent_with_overrides` on session create, is applied too.

```python
model={"id": "claude-opus-5-6", "inference_geo": "us"}
```